A newly hired commercial counsel at a logistics company receives a supplier's contract and wants to know the order in which her review tool will work through it. She uses Anthropic's commercial-legal plugin, from the GitHub repository anthropics/claude-for-legal. Its vendor-agreement-review skill, which `/commercial-legal:review` loads when it detects a vendor agreement, opens its workflow with three steps.

Step 1, Orient, is a single fast read that establishes the basic facts of the deal. Step 2, the Deal-breaker check, looks for the one term the team treats as a hard no. Step 3, Term-by-term comparison, sets each contract section against the team's playbook, meaning the positions stored in `~/.claude/plugins/config/claude-for-legal/commercial-legal/CLAUDE.md`. The result is a review memo, drafted for an attorney to verify and decide on.